"Do not guess scopes" is the instruction in step 3, "Map Endpoint -> Required Scopes", of the Token and Scope Troubleshooting guide in the partner-built Zoom plugin for Claude. The guide points to two places instead. The `zoom-rest-api` references are where an endpoint's required scopes are looked up. The file `general/references/authorization-patterns.md` covers RBAC (role-based access control) and scope validation strategies. The plugin lives in Anthropic's knowledge-work-plugins GitHub repository.